The Data retention page of the Claude Console (https://platform.claude.com/data-controls/retention) holds **Policy for new workspaces**, the organization-wide policy for Enterprise Frontier Safeguards, a beta feature of Claude Platform. The top of that page lets you choose between **Organization** and an individual workspace. Select **Organization**, then look for the policy. The same route serves for setting the policy the first time and for changing it later.